TLS settings and the login method both affect whether a self-hosted Claude Managed Agents server starts after an upgrade, regardless of the release it came from. For TLS, a database connection string must not use `ssl`; the parameter to use is `sslmode`. For login, look at how the server authenticates to the database. Unless it's with a SCRAM password (a token login, for instance, isn't), remove `channel_binding=require`.